Two teammates at a small events agency notice something odd. Whenever one of them starts the Zoom listener on his laptop to test a change, the copy running on the server stops getting updates. When the server copy reconnects, the laptop copy goes quiet.

A likely explanation is that both copies share one subscription. According to the WebSockets troubleshooting guide in the partner-built Zoom plugin for Claude, found in Anthropic's knowledge-work-plugins repository, Zoom WebSockets event subscriptions have a single-connection limit per subscription. Opening a new connection may close the previous one, which the guide lists among the common causes of disconnects and reconnect loops.

The guide's advice is to ensure only one active connection per subscription. For these two, that means shutting down the server listener before starting the laptop one, so the two never compete for the same subscription.